A help-desk tool sorts incoming tickets into queues with Claude Haiku 5.5. The developer copied a helper from an older Python project that allots the model a fixed number of tokens for reasoning, and each call to the Claude API now comes back as a 400.

Claude Haiku 5.5 supports only adaptive thinking, the form of extended thinking that has no fixed token budget. The copied helper sends `budget_tokens`, the field older models use to size their reasoning, and Claude Haiku 5.5 rejects it with a 400. Nothing needs to be added to turn reasoning on, because adaptive thinking is on by default for this model. Deleting the helper's `thinking={"type": "enabled", "budget_tokens": ...}` argument from the `client.messages.create` call removes the cause of the error, and the ticket sorter still gets thinking.